An events agency records some client meetings to Zoom's online storage, and its developer wants the Windows app to follow those requests and warn staff when space runs out. The Zoom Meeting SDK's listener interface, `IMeetingRecordingCtrlEvent`, includes callbacks for cloud recording, meaning recordings saved to Zoom's cloud storage. As the partner-built Zoom plugin (anthropics/knowledge-work-plugins) describes them, `onRequestCloudRecordingResponse(RequestStartCloudRecordingStatus)` carries the response to a cloud recording permission request. `onStartCloudRecordingRequested(IRequestStartCloudRecordingHandler*)` fires when the host receives a cloud recording request. `onCloudRecordingStorageFull(time_t gracePeriodDate)` warns that cloud storage is full, which is where the staff warning belongs. The plugin's example prints an error there:

```cpp
void MeetingRecordingCtrlEventListener::onCloudRecordingStorageFull(time_t gracePeriodDate) {
    std::cerr << "Cloud recording storage full!" << std::endl;
}
```